Dmitri runs a small agency and wants to type `/tally` at the Claude Code prompt to see how many tools Claude has used. No such command exists, so he needs to add it.

A Claude Code mod can add the slash command. A mod is a plugin whose code registers event handlers, called hooks, and it needs Claude Code v2.1.287 or later. Dmitri calls `$.command.register`, part of the mods API `$`, in a hook for `session.start`, the event that runs before the first prompt and on each reload:

```javascript
on('session.start', async ($, e, next) => {
  await $.command.register({
    name: 'tally',
    description: 'Show how many tool calls Claude has made',
  })
  return next(e)
})
```

The name `tally` adds `/tally` to Claude Code, and `return next(e)` lets the session start as usual. A separate `command.run` hook supplies the text that the command prints.